**Bug or intended behavior? A decision guide for the copilot-kit-ag-ui server**

Several behaviors of the copilot-kit-ag-ui demo server, found under `managed-agents/` in Anthropic's claude-quickstarts repository, look like faults but have known causes. The demo's `verify` skill for Claude Code records them.

*The server will not boot.* Check for an agent identity. One of two things must be present: a `claude-lock.json` file, which `ant apply agents environments` creates, or the three ID environment variables `ANTHROPIC_ENVIRONMENT_ID`, `ANTHROPIC_AGENT_ID` and `ANTHROPIC_AGENT_VERSION`. When neither exists, the boot failure is deliberate, and the fix is to provide one of them.

*The server runs under `npm start` but serves no static files.* Look for the `web/dist` directory. Static serving activates only when it exists, so `npm run build` belongs before any probe of a server started with `npm start`. After a build, `GET /` returns `web/dist/index.html`.

*An unknown path returns 404.* This is expected. The server has no SPA catch-all, the fallback route that would return the single-page app for unrecognized URLs.

*A cross-origin request gets no CORS header.* CORS (cross-origin resource sharing) is tested by sending an `OPTIONS` request that includes an `Origin` header. With `ALLOWED_ORIGINS` set, an allowed origin gets `Access-Control-Allow-Origin` echoed back and any other origin gets no such header. A missing header is therefore correct for an origin that is not allowed. For an origin that should be allowed, compare the `Origin` value that was sent with the contents of `ALLOWED_ORIGINS`.